**Q: Our company already has a zero-retention deal for the Claude API. A few of us now run Claude Code with our pay-as-you-go API keys. Does that deal extend to it, or do we need Claude Enterprise?**

It extends to it, provided two conditions hold. The pay-as-you-go API keys must come from a Commercial organization, and that same organization must have a Legacy ZDR (legacy zero data retention) arrangement for the Claude API. Claude Code used with those keys is then covered, without going through Claude Enterprise, which has its own separate offering.

Since ZDR is enabled per organization, check which organization issued the keys. To confirm that it has Legacy ZDR, read your contract terms or ask your Anthropic account representative.